# Reading a teammate's batched Claude results

Two developers run their requests in the same Claude Console Workspace. One submits a bulk job of Messages requests, and the other later wants to look at the outcome. That works, because a request can view every batch created in the Workspace it runs in, results included. The rule behind it is the Workspace scoping of Message Batches in the Message Batches API.